With async tools in use, a session in Claude Managed Agents (beta) has two properties that matter to anyone reasoning about tool calls. First, the agent makes its tool calls from scripts. Second, several of those scripts can use the shell, the place where the built-in `bash` tool runs bash commands. Both points describe sessions that have async tools.